A developer's download tool draws a progress bar from the size that a server announces up front. Against one route of Anthropic's Compliance API the size never arrives. She also wants every file of a multi-file version in one bundle.

The route is Download Code Artifact Version Content:

```
GET /v1/compliance/apps/code/artifacts/{artifact_id}/versions/{version_id}
```

It streams the content of one version of an Artifact as the response body, in chunks with no `Content-Length`. The missing size is expected, so her tool has to read the stream without it.

For the bundle, she uses `multi_file_format=zip`. With it, a version that has more than one file comes back as a ZIP archive of its files. There is an exception: this does not apply to a Claude Doc or a Claude Sheet, meaning an Artifact whose `artifact_type` is `claude_docs` or `claude_sheets`. Her code should not expect an archive for those two types.